**Three surprises to design around when scripting Claude in Slack**

A credential is still live although the person who created it left months ago. A setting stored by code has been replaced because someone edited it more recently in Slack or claude.ai. A removed channel has lost its sessions and memory, and nothing reverses that. Each outcome is expected behavior: Enterprise Admin API keys outlast their creators, the newest change prevails, and removal is final. Together they are the planning considerations for the Claude Tag API, in beta for Claude Enterprise organizations.